"Before I extract: how have the sources been privilege-screened?" is the question a user must answer before any timeline extraction begins. Three answers are offered: A for all sources cleared, B for mixed or not yet screened, and C to abort and screen first, which halts work until screening is done and the skill is run again. The question is the privilege gate, Step 0 of the `/chronology` skill in the litigation-legal plugin of Anthropic's claude-for-legal repository, and it comes first on every run.